After a summary replaces old turns and recent turns stay, the `thinking` blocks in those recent turns no longer match what precedes them. On Claude Haiku 5.5 and other preserved-thinking models, the Claude API rejects or drops such blocks. Lacking the `compact-2026-09-04` beta, neither tail-kept nor background compaction can be made append-only on the client. The harness can remove the thinking from the turns it kept, or send `drop_block` (drop the stale reasoning instead of failing) starting at the swap. The preferred design outside the beta is simple compaction, done synchronously.